**Cleanups or bugs: choosing between `/simplify` and `/code-review`**

For reuse, simplification and efficiency cleanups in Claude Code, the command to run is `/simplify`. For bugs and CLAUDE.md violations it is `/code-review`, which version 2.1.328 limited to those two categories on most models on November 19, 2026. The labels Important, Pre-existing and Nit came to `/code-review` findings on most models in that release too, along with a suggested fix closing each summary. A review with nothing to report began listing "Code review found no issues."